Short-term Amazon Bedrock bearer tokens (API keys for calling Claude in Amazon Bedrock without signing requests) have three defining limits. Lifetime: up to 12 hours, or until the AWS session that generated the token ends, whichever comes first. Permissions: those of the IAM identity that generated it. Location: the token works only in the AWS region where it was generated.